**I assumed one failed tool call cancels everything else in the turn. I'm running the browser and computer toolsets together in the Claude TypeScript SDK, so will a failed desktop click wipe out the browser calls too?**

It won't. With both beta toolsets in a request, the SDK's tool runner (the helper that runs the agentic loop, in Python and TypeScript alike) limits skipping to the toolset where the failure happened. Once a call fails, the runner drops only that turn's later calls addressed to the same toolset.

Suppose a turn holds a computer `left_click`, a browser `navigate`, and then a computer `type`. If the click fails, the `type` call is skipped, and the `navigate` call isn't skipped because of it.